The README of anthropics/claude-code-playground, the Anthropic DevRel team's playground for Claude Code, sends readers with other needs to five other Anthropic repositories on GitHub:

- anthropics/skills: Agent Skills examples and the skills spec
- anthropics/claude-quickstarts: deployable starter apps to clone
- anthropics/claude-agent-sdk-demos: Claude Agent SDK demo apps
- anthropics/claude-cookbooks: API notebooks and tutorials
- anthropics/claude-plugins-official: installable Claude Code plugins